An access token obtained by signing in with the `ant` CLI can manage admins of a Claude Console organization through the Admin API, provided the person who signed in is an admin. Managing admins means inviting an admin, giving a member the admin role, or changing or removing an admin. One more condition applies when IP allowlisting is on: the token has to be used from an address on the list.